If Fairview's 07:00 production day start were silently applied to Brantford, whose day starts at 06:00 in the plugin's example, one plant would be running on another's shift boundary. Claude for Manufacturing guards against this with two instructions to its skills. A value scoped to a site must be resolved through that site's block before any fallback to shared values, and a run covering several sites calls for asking which site instead of assuming the default. Both rules belong to the site structure of the plugin's config profile.